# Comparing deployment tools for the Claude Enterprise MCP tunnel stack

Whichever tool deploys an MCP tunnel stack, the division of labor is the same. An Owner or Primary Owner creates the tunnel and its tokens in claude.ai, an engineer deploys the stack, and the organization's MCP servers then become connectors. The tool does affect the target and the certificate choice.

| Tool | Target | Certificate constraint from the tool |
| --- | --- | --- |
| Helm | Kubernetes | Take the first option that fits |
| Argo CD | Kubernetes | Take the first option that fits |
| `kubectl apply` | Kubernetes | **Your own server certificate** |
| Kustomize | Kubernetes | **Your own server certificate** |
| Docker Compose | Linux host | Has a separate setup procedure |

**Certificates.** The proxy, `mcp-proxy`, presents a server certificate from a certificate authority (CA) that the tunnel trusts. Picking `kubectl apply` or Kustomize commits you to creating a dedicated CA and to issuing and renewing that certificate yourself. In return, it is the one option of the three that keeps the CA key out of the deployment. The Owner creates no setup token for it, nor for **Your own CA**. Clusters that share a single CA must use one of those two options regardless of tool.

**Signatures.** Anthropic's release workflow signs the chart and the `tunnel-gateway` and `tunnel-client` images, but Helm, Argo CD, and Docker all ignore the signatures. Run cosign 3 or later yourself ahead of every install and upgrade.

**Capacity and tooling on Kubernetes.** Two pods run, and a rollout adds one more, so leave room for three that each request 1 CPU and 1 GiB of memory. The prerequisites list `kubectl`, Helm 3.19 or later, cosign 3 or later, and OpenSSL 3, with commands run in bash or zsh.